# Handoff memo: what other teams owe the self-hosted Claude Managed Agents upgrade

Our deployment of self-hosted Claude Managed Agents moves from 0.16.0 to 0.20.0 in the next maintenance window. Four tasks depend on systems that the platform team doesn't own. Please confirm each one beforehand.

**Database team.** We connect through a connection pooler, using strings that we wrote. Check every string against the forms that the new release can't accept, since some of them stop the migration and others stop the server. The migration is a schema change that can't be undone. This check applies to upgrades from 0.17.0 or earlier.

**Network team.** Please hold all proxy changes for now. A deployment on 0.16.0 or earlier that has a proxy, a firewall with path rules, or a model gateway must complete the steps for proxies, firewalls, and model gateways before it upgrades or alters a proxy. Without them, requests can fail and sessions can lose files.

**Owners of the token-verifying service.** Your service checks agent tokens, and its rules need updating for the new claims. If the rules stay as they are, a deny rule on `sub` lets tokens through. This also applies from 0.17.0 or earlier.

**Identity team.** Send us the named groups that should hold `admin`. Our current group pattern `*` gives that role to everyone, and 0.20.0 doesn't start that way; a `default_role` that grants `admin` has the same effect. People who end up with a lower role will see only what they created. We also sign in through Google, an issuer that other organizations share, as is GitHub Actions. We must limit who gets a role, or the server might not start, or strangers might be able to sign in.